**Two environment variables added in Claude Code 2.1.141**

`CLAUDE_CODE_PLUGIN_PREFER_HTTPS` and `ANTHROPIC_WORKSPACE_ID` are environment variables introduced in Claude Code 2.1.141.

```
CLAUDE_CODE_PLUGIN_PREFER_HTTPS
ANTHROPIC_WORKSPACE_ID
```

The first clones GitHub plugin sources over HTTPS instead of SSH and is meant for environments without a GitHub SSH key. The second is for workload identity federation: when the federation rule covers more than one workspace, it scopes the minted token to a specific workspace.